**Can I rename files in the default hillclimb directory?**

*I'm using the default `.claude/hillclimb/<flow>/` layout for tuning my Claude app, but I'd like `state.json` instead of `_state.json`, and `round1/` instead of `v1/`. Harmless?*

Leave those names alone. The report generator for the `/claude-api hillclimb` loop reads that directory tree directly, which makes the default layout's file names and field names an exact contract. Use `_state.json`, `results.jsonl`, `summary.json`, `baseline/`, `v1/` and the rest as spelled, and do the same for fields such as `train_ids` and `test_ids` in `_state.json`. What you are free to choose is where the working directory sits in your repo.